A property management company wants no encrypted files uploaded to Claude. Its developer reasons that encryption hides labels, so refusing anything whose label can't be read should cover the goal. Testing turns up an encrypted lease PDF and an encrypted archive that both pass.

The company uses the beta file checks in Inference hooks, the Claude Enterprise feature where an AI security server allows or denies uploads. Each file frame, the message for one upload, reports the Microsoft Purview label read in `sensitivity_labels.type`. Denying `unreadable` catches only files that give that answer, and some encrypted files give another. A PDF file that opens with no password normally comes back as `found`. An encrypted ZIP file normally comes back as `not_applicable`.

The developer should stop treating `unreadable` as an encryption detector and decide separately how the rule handles `found` and `not_applicable`.